**For SSO on self-hosted Claude Managed Agents, can I type my identity provider's address from memory, or does the spelling need care?**

Copy it from a real token. `issuer_url` must be written exactly as it appears in the `iss` claim of the provider's tokens. It belongs to an entry of `auth.issuers`, the list of OpenID Connect issuers whose tokens the server accepts. That list has no default and can be set only in the settings file.

```yaml
auth:
  issuers:
    - name: corp-sso
      issuer_url: https://login.example.com
      audiences: [cma-server]
      roles:
        - group: platform-admins
          role: admin
```

`name`, `issuer_url`, and `audiences` (the allowed `aud` values) are required, along with `roles`, `default_role`, or both. The `name` labels the issuer in log lines, and the server records it as part of the creator of each resource.